Not every difference between two URLs matters when Claude Managed Agents (beta) looks for the credential that belongs to a Model Context Protocol (MCP) server. Host casing, a default port and a trailing slash are harmless, since normalization removes them from both sides. A different path, a different subdomain or a non-default port prevents the match, and the connection is attempted unauthenticated if no other credential fits. These rules govern the comparison of the agent's declared server `url` with a vault credential's `mcp_server_url`.